**Our support bot's tone rule changed halfway through a chat. Is overwriting the old `role: "system"` entry in `messages` the clean way to handle that?**

No, leave it and append a new one. In the Claude Messages API, you revise a mid-conversation system message by adding another `role: "system"` message with the updated rule. Editing or deleting one that was already sent invalidates the prompt cache from that position onward. On models with preserved thinking, it also invalidates every later thinking block, and the request can get a 400 error.

If a rule should cover one turn only, send it turn-scoped from the start with `clear_at: "next_user_message"` and leave it in place afterward. That option is in beta and needs the `mid-conversation-system-clear-at-2026-08-21` header.